**Telling the Claude API which skill's versions to list**

The choice of skill is made in the URL itself when calling the Claude API's beta List Skill Versions endpoint. The skill's unique identifier, a string, goes between `/v1/skills/` and `/versions`. Validating that identifier against a fixed length or pattern is risky, because both the length and the format of these IDs may change in the future. The path parameter that carries the identifier is named `skill_id`, and the endpoint has no other path parameter.